Access to chats, files, and projects depends on the type of organization: Anthropic says reading them requires a Claude Enterprise organization. The requirement concerns the Compliance API. Although admins of eligible standalone Claude API or Claude Platform on AWS organizations can now enable the Compliance API on their own in Claude Console, switching it on does not remove the Claude Enterprise condition for those three kinds of content.